At the start of every Claude Code session, Bastian's bottom bar reads `--` where the context figure should be. He teaches a programming course and would rather not project a half-empty display to his class.

In the JSON that Claude Code sends to a status line script, fields may be `null` before the first API response completes. That explains `--` or empty values early in a session. The remedy is to handle null values in the script with a fallback, such as `// 0` in jq:

```bash
input=$(cat)
used=$(echo "$input" | jq -r '.context_window.used_percentage // 0')
echo "ctx: $used%"
```

The script now prints 0 while `context_window.used_percentage` is `null`. If values remain empty after multiple messages, Bastian should restart Claude Code.